# Review: a developer setup plan for Claude Code with the HIPAA configuration applied

An administrator at a Claude Enterprise organization that has the HIPAA configuration applied submits this setup for new developer computers. The plan includes no Claude Enterprise sign-in and recommends the Claude Code extension for VS Code.

```bash
export ANTHROPIC_BASE_URL="<LLM gateway URL>"
export ANTHROPIC_AUTH_TOKEN="<token>"
claude
```

**Line 1.** A custom `ANTHROPIC_BASE_URL` makes the session ineligible for the HIPAA configuration, whether it points to an LLM gateway or anywhere else. Switching to a cloud provider wouldn't fix this. Amazon Bedrock, Google Cloud's Agent Platform, Microsoft Foundry, Claude Platform on AWS, and a Claude apps gateway are ineligible too.

**Line 2.** On a computer with no Claude Enterprise sign-in, authenticating with `ANTHROPIC_AUTH_TOKEN` is ineligible. Replacing it with `apiKeyHelper` on that same computer gives the same result.

**Line 3.** Claude Code remains usable on this connection, so a working session doesn't prove that the configuration applies. It takes effect only when the developer signs in with a Claude Enterprise account and Claude Code connects directly to the Claude API.

**Editor recommendation.** The Claude Code extensions for VS Code and JetBrains keep working with the HIPAA configuration applied, but they aren't part of Claude Code (local mode), and the organization's Business Associate Agreement (BAA) doesn't cover them.

**Requested changes.** Remove both exports, have developers sign in with their Claude Enterprise accounts, and recommend Claude Code in the terminal or in the Code tab of Claude Desktop.